**Q: How do I get my model out of Claude 3D Builds, and which file type should I pick?**

Click "Share," then "Export," and choose one of three formats. STL carries the shape only and suits most 3D programs. 3MF is the choice for 3D printing with colors and print settings. STEP is for opening the design in other computer-aided design (CAD) programs. So if you want a print that keeps its colors, pick 3MF rather than STL, and if you plan to continue the work in CAD software, pick STEP. Meshes such as scans and sculpted figures can't be exported as STEP. Claude 3D Builds is in beta on Pro, Max, and Ultra plans.